**Our script uses `claude -p` to pick up a session that was started under a different API key. On some machines it now stops. Why, and how do we override it?**

Claude Code 2.1.341 (December 9, 2026) changed `claude -p` to stop before continuing a session that belongs to another account or API key. The change was announced as rolling out, so it may not have reached everyone at the same time.

If continuing across accounts or keys is what you intend, either of two overrides lets it proceed. Pass the `--allow-account-switch` flag, or set this environment variable for the script:

```bash
export CLAUDE_CODE_DISABLE_ACCOUNT_DIALOG=1
```

Only one of the two is needed.